**I've budgeted a couple of days to write rendering code so our eval runner can display screenshots and generated pages in the report. Where should I start?**

You can likely skip that work. The full report viewer used by `/claude-api hillclimb` ships with prebuilt slots, shown in its Transcripts tab, and the runner's only task is to fill them. There are three. Input artifacts go in `attachments` on the case's `results.jsonl` row. Output artifacts go in `attachments` on the trace turn that produced them. Rich content in the response text, meaning fenced `html`, `svg` or `json` blocks in an assistant turn without attachments, gets a render toggle automatically. These slots belong to the full viewer alone; the lite report renders none of them and links each trace file.